**Send to Claude in a Claude Docs comment thread**

Send to Claude is a checkbox on comments in Claude Docs, where teams share and edit documents directly in Claude. When a legal review needs a change, you reply in the comment thread with the box checked and say what to change. Claude can then make the edit in the doc. With the box unchecked, a collaborator's comment goes up as a question for the review's author.